**Q: Surely the commerce-agents reference agents send only the tools that are relevant to a given request?**

No. In the anthropics/commerce-agents repository, every registered tool ships on every request, and the executor decides on arrival whether a call can be served. Deciding `tools[]` membership per request would break the cache hit.

The order is also set. `build_tools` in each role's `tools/registry.py` emits:

1. the built-in tools in a fixed order, with the `load_skill` enum sorted (the merchant builder adds `run_analysis` after them when enabled),
2. extensions, in the order given,
3. `web_search`, when enabled.